A pitch deck slide can go wrong in its text in several ways, and each has a set remedy. A block of unstructured text should be split into bullets (✓, ×, •). When bullets vary, one style should be defined and applied throughout. When fonts differ between boxes, same-level boxes should be standardized. When text is hard to see against its background, every text element should be audited. These remedies are listed in the Common Failures table of the pitch-deck skill, part of the Pitch Agent plugin in Anthropic's financial-services repository.